Teachers upload exam papers as PDFs to a grading assistant, which should highlight each student's answer on the page. The developer passes the PDF straight to Claude, and no scale factor makes the highlights line up consistently.

When the Claude API receives a PDF, it rasterizes the pages on the server, meaning that it turns them into pixel images, at sizes the developer doesn't control. Claude's coordinates refer to those images, so they can't be reliably mapped back to the document.

The grading assistant should rasterize each page itself and send the results as images. It then knows the exact dimensions. A page image within the model's limits is not resized, and the coordinates match it directly. Those limits are 2576 px and 4784 visual tokens for Claude 4.7 and later models, and 1568 px and 1568 tokens for all others.